**`gke.sandboxAPIVersion` before a sandbox chart reinstall**

`gke.sandboxAPIVersion` must be removed from the sandbox values file (`cma-values.yaml`), if you set it, before you reinstall the self-hosted Claude Managed Agents sandbox chart on a GKE cluster that removed Agent Sandbox `v1alpha1`. In the same file, check that any `image.tag` or `image.references` matches your server's release. Change no other `egress` or `gke` value at this point, because reinstalling doesn't remove old policies.